**`mcp-client-2026-11-21` in the Anthropic SDK for Rust**

`mcp-client-2026-11-21` is the beta header value that enables images in MCP tool results, a feature added in version 0.3.0 of the Anthropic SDK for Rust on 2026-12-18. It is sent in place of earlier MCP beta headers. With that release, items in `mcp_tool_result` content became either text or image blocks in the beta types, so any code assuming text has to check each item's type.